Whether a safety check applies on every execution path of the reference agents in anthropics/commerce-agents depends on where the check sits. There are three paths, and any trust-and-safety rule placed inside a tool call applies on each of them. According to the commerce-builder plugin's `commerce-trust-safety` skill, the reason is structural: the three paths share one executor.